BlackLine, a finance and accounting platform powered by Claude, says in its Claude Marketplace listing that it orchestrates financial workflows. By this it means coordinating AI agents, people and processes across complex financial operations. The listing attaches two outcomes to the capability: manual effort goes down, and finance teams remain in control while that happens.